Kwame leads an accounting team that closes its books in a particular way, and he does not want Claude to guess at the routine. He wants the work done as his own staff would do it.

Cowork, which Anthropic describes as the mode of Claude for delegating real, multi-step work, can be taught how a team works. Anthropic's on-demand webinar "Cowork Workshop: Foundations" names four means of doing so: global instructions, projects, skills, and plugins. All four serve to encode a team's processes, in Anthropic's words, "so Claude runs them the way you would." Kwame's route is to put his team's procedures into these four forms. The one-hour webinar lists this as one of its three learning topics, under the title "Teach Cowork how your team works."